Two developers of a recipe-planning app disagree about search. Their company has used its own encryption key with Claude Enterprise for some weeks. One of them assumes that whatever makes chats findable must sit outside that key, so he keeps a private spreadsheet of chat links.

The key does reach the index. With a customer-managed encryption key (CMEK), chats and project files that are added or updated after the key takes effect are indexed for search under the customer's key. The key takes effect up to a day after it is added, and an update to an older chat or file counts as much as a new addition.

Two gaps apply. Content added on the day the key was added might be missing from search until it's next updated. So might content added between key setup and December 10, 2026, if the key was added before that date.